A Python pipeline translates long video-game scripts scene by scene, and its loop branches on one status value to decide whether the history was just condensed. Every so often a turn slips past that check and is saved as a finished, empty translation.

The pipeline uses threshold compaction in the Claude Messages API (beta, header `compact-2026-01-12`) with `pause_after_compaction` set to `True` on the `compact_20260112` edit, and it tests `response.stop_reason == "compaction"`. That test is incomplete. When safeguards block the summary, the API still pauses, but the stop reason is `refusal`. What every pause has in common is a `compaction` block, the content block meant to hold the summary, so look for that:

```python
paused = any(block.type == "compaction" for block in response.content)
```

After detecting a pause, check whether the block's `content` is `None`. If it is, no summary was written, and the original messages must be kept when continuing.